The author of a genealogy agent has two worries about automatic pruning of its archive lookups. Might the census record fetched a minute ago vanish before one fetched an hour ago? And might an emptied lookup read as though the archive had returned nothing?

Tool result clearing (`clear_tool_uses_20250919`), part of the context editing beta on the Claude API, addresses both. When the strategy activates, the API automatically clears the oldest tool results in chronological order, so the hour-old record goes before the recent one. Each cleared result is replaced with placeholder text that tells Claude the result was removed.

The author writes neither ordering logic nor placeholder text. The request lists `{"type": "clear_tool_uses_20250919"}` under `edits` in `context_management` and carries the beta header `context-management-2025-06-27`. The application's own copy of the conversation keeps every record unmodified.